**Q: I inherited a federation rule on the Claude API from a teammate and can't tell which account it issues tokens for. How can I find out?**

Retrieve the rule with `GET /v1/organizations/federation_rules/{federation_rule_id}` and read its `target` object, because a federation rule mints an OAuth access token for its resolved target. Here is an example in which the target is a service account:

```json
"target": {
  "service_account_id": "svac_01SDCCSbTxrXDpWc1phhtcfK",
  "type": "service_account",
  "service_account_name": "service_account_name"
}
```

In this example, `type` is `"service_account"`, the `service_account_id` starts with `svac_`, and `service_account_name` holds a placeholder for the account's name. To make the request, use an OAuth access token with the `org:admin` scope, since Admin API keys are not accepted.